**SEP-2575: server duties after cancellation**

SEP-2575, the Final Model Context Protocol (MCP) proposal created 2025-06-18 and titled "Make MCP Stateless", sets two rules for a server whose client has cancelled a request. The server SHOULD stop work on the request as soon as practical. It MUST NOT send any further messages for that request. The rules cover both ways of cancelling: closing the SSE response stream on HTTP and sending `notifications/cancelled` on STDIO. The SEP describes the design as accepted, and the current MCP specification governs today's requirements.